A dream in Claude Managed Agents (research preview) reads a memory store and past sessions, and it never deletes or modifies those inputs. Its writes go to a separate output memory store. If the dream ends as `failed` or `canceled`, that output store persists as-is, holding partial contents that show what was produced before the run stopped. A developer who has no use for the partial store cleans it up through the Memory Stores API.